**The user closes the app and returns the next day**

Someone leaves while Claude's long response is paused and comes back later wanting the rest. Whether the token still works depends on timing, since it expires after 24 hours. For that reason, the app should save the incomplete text as well, in case it has to carry on with no token. For a normal resume it needs the original request, every complete block, the newest token and, if one exists, the latest `container` ID. Saving this state is the recommended practice for Resumable Messages, the Claude API beta that uses the `resumption-2026-10-08` header.